Ingrid's configuration endpoint accepts her colleagues' tokens as valid, then refuses all of them as not entitled. Inspecting one, she finds an `oid` but nothing about team membership.

Microsoft Entra ID does not emit `groups` or `roles` in access tokens by default; the `oid` claim is always present. A Claude Desktop bootstrap server, the HTTPS endpoint that returns each user's configuration, needs one of those claims to authorize by group or role. Ingrid can enable the groups claim under App registration → **Token configuration**, or define **App roles** and assign users via **Enterprise applications**. An organization on Okta creates a custom authorization server with an audience that the bootstrap server validates, then adds a `groups` claim with a group filter to that authorization server.